# Worked example: what an untrusted agent can reach in openshell-policy

The openshell-policy reference in anthropics/claude-quickstarts treats the agent as untrusted. Suppose a Claude Managed Agents session, with its tools in an NVIDIA OpenShell sandbox, has an agent that tries to gain more access than it started with.

**It looks for a token.** It finds one: the agent's shell runs as the same user as the sandbox's worker, so the session token is readable.

**It calls the API.** The shell is a child of the worker and may use the six routes of the policy's base rule. Four are pinned to this session and lead to no other. For `work/*/heartbeat` and `work/*/stop`, which are pinned only to the environment, the policy is not the limit; the API's check of the session token is.

**It asks for a new rule.** Where proposals are on, the request waits for `agentpolicy grow`, the reviewer service on the sandbox host, which decides each pending proposal. Optionally a reviewer agent adds judgement. That agent is a Managed Agents session with no worker and one custom tool, `decide`.

**It tries to raise the ceiling.** The ceiling is the signed file of the most access its profile (kind of agent) may ever hold. The signing key belongs to the policy owner and reaches no machine that runs agents.

**It looks for the Docker socket.** The gateway and operator hold that socket, which grants everything on the host, and no sandbox is given it.

**It attacks the supervisor.** This container ends TLS and parses the agent's traffic. Under `stack/openshell` it holds the gateway client certificate, since `make pki` makes only one and `gateway.toml` names it as the Docker driver's `guest_tls_cert`. A bug there would give the agent the certificate. ARCHITECTURE.md says a separate supervisor certificate, with a subject mapped to no user, would close this; the subject awaits NVIDIA's word.